**Q: I've been treating `callId` and `callLogId` as interchangeable in Zoom Smart Embed events, available from the first ring. Is that safe?**

No. The two fields show up at different points, according to the field-level reliability notes in the Smart Embed Event Contract, a reference file in the partner-built Zoom plugin for Claude. The contract says that `callId` appears early in the call lifecycle, while `callLogId` appears in completion-oriented events.

A handler that runs near the start of a call should therefore look to `callId` and should not count on `callLogId` being there yet. Code that needs `callLogId` belongs with the completion-oriented events, since those are where the contract places that field.